**Q: How do I remove an uploaded file using the Anthropic Go SDK? And does the call return anything besides an error?**

Use `client.Beta.Files.Delete`, part of the beta Files API. It needs three arguments: a `context.Context`, the file's ID as a string, and an `anthropic.BetaFileDeleteParams` value. On the wire this becomes DELETE /v1/files/{file_id}.

It does return more than an error. The first return value is a `*anthropic.BetaDeletedFile`, a different type from the `*anthropic.BetaFileMetadata` that uploads and metadata lookups produce, so assign both values:

```go
deleted, err := client.Beta.Files.Delete(ctx, fileID, anthropic.BetaFileDeleteParams{})
if err != nil {
	return err
}
_ = deleted // *anthropic.BetaDeletedFile
```